**Q: After moving our Claude Managed Agents sessions from `limited` to `unrestricted` networking, the agent reads sites we never approved. Why did the host list stop working?**

An environment's `allowed_hosts` constrains `web_search` and `web_fetch` only under `limited` networking. `unrestricted` networking places no limit on the web tools, so the environment stopped filtering them when you switched.

The control that holds whatever the environment is the per-tool list: `allowed_domains` (only these hosts) or `blocked_domains` (never these hosts) on the tool's entry in the `configs` array of `agent_toolset_20260401`.

```json
{ "type": "web_fetch", "name": "web_fetch", "enabled": true, "allowed_domains": ["docs.example.com"] }
```

Add a list to the `web_search` entry as well, since each tool carries its own. Under `limited` networking, the per-tool list and `allowed_hosts` both apply.